A solo trademark practitioner has just approved a list of substitute words that rivals might use in place of her client's name, and she asks what happens to that list now. In the `/ip-legal:clearance` skill from Anthropic's claude-for-legal repository, these groups of substitutes are called adjacent families, and the next step depends on her tools. If a trademark search tool is connected, Claude is told to re-run the search against each confirmed family, covering exact matches, phonetic matches and, where relevant, translation of foreign equivalent. The results go into the Similar Marks table with the `Adjacent family` source noted. If no connector is available, Claude says so and lists the families as explicit next-step input for a full professional search. The skill does not allow the sweep to be skipped silently.